# Decision guide: which routing setting does your Claude apps gateway need?

The Claude apps gateway forwards model requests to upstreams, the provider entries listed in `gateway.yaml` and tried in order. Match your goal to a setting.

**You want more than one AWS region.** Define one Amazon Bedrock upstream per region, each with its own `region:`. Non-US and AWS GovCloud (US) regions call for a `models:` block.

**Traffic should use a VPC endpoint or a FIPS endpoint.** Set `base_url:` on the upstream to that endpoint's URL.

**You have capacity in a second AWS account.** Add one Bedrock upstream per account. `auth: {}` uses the pod's identity through the default chain. To reach the other account, add `assume_role` for short-lived credentials, or put explicit credentials (`aws_access_key_id` and `aws_secret_access_key`) or a bearer token in `auth:`.

**You bought provisioned throughput.** List that Bedrock upstream first and, in `models:`, map the model to the provisioned-throughput ARN under that upstream's name. Leave the on-demand ID on the others so that provisioned capacity runs out before failover. A typical chain continues to on-demand in another region, a second account, and finally the direct Anthropic API, where different terms govern the request.

**Each team should have its own upstream.** Give each team's upstream a `groups` list of identity provider (IdP) groups, and only developers in those groups reach it. This needs Claude Code v2.1.314 or later on every gateway replica.

**An upstream should serve only some models.** Give it a `models` list, and it is tried only for those. A `mantle` upstream must have one. Separately, a custom model `id`, meaning one that isn't a built-in Claude model, skips any upstream missing from its `upstream_model:` map.